# Decision guide: do it yourself, ask Claude, or use hardware?

The iOS Simulator pane in Claude Code Desktop shows a simulated device that both you and Claude can operate. It is a public beta on macOS for Pro, Max, Ultra, Team, and Enterprise plans, excluding Enterprise organizations with a HIPAA configuration enabled and third-party providers. The right route depends on the device and the action.

**iPhone Duo (Claude Desktop v4.29.0 or later, Xcode 27.1 or later): either of you.** For a quick fold, click **Closed**, **Half open**, or **Open** next to the rotate button, or hover over those buttons and drag the slider above them for an in-between angle. For a specific number, ask Claude, which accepts the three poses or a half-open hinge angle from 1 to 179 degrees.

**Apple TV (Claude Desktop v18.35363.0 or later): hardware for two gestures.** In the pane, use the on-screen remote, or click the TV screen and press the arrow keys, **Return** to select, and **Esc** to go back. Text goes in after you select a text field. Swipes and long presses call for a physical Apple TV.

**Apple Vision Pro gestures (same version): ask Claude for zoom.** A click taps, typing enters text, click-and-hold pinches and holds, a drag pinches and drags, and **Home** under the screen opens Home View. A two-handed zoom is tested by asking Claude to zoom.

**Apple Vision Pro viewpoint: only you.** Look with the **Look** pad, a right-drag or **Control**-drag, or **Option** plus an arrow key. Move with the **Move** pad, scrolling, or **Option+Shift** plus an arrow key. Click the screen before using the keyboard. **Reset view**, between the pads, returns to the starting view.